# How a GitHub repository keeps a Claude plugin marketplace current

On Team and Enterprise plans, an organization plugin marketplace is a curated set of plugins that owners distribute to members. Cowork and Skills must both be enabled for the organization first. A GitHub-synced marketplace takes its contents from a repository, and a *sync* is the operation that brings the marketplace in line with that repository.

The first sync needs no action, because it runs as soon as the repository is connected. Later syncs depend on the "Sync automatically" option, which starts out on and can be switched off in the GitHub creation flow. While it is on, merging a pull request into the default branch starts a sync whether or not any plugin's version number changed. Pushing straight to the default branch starts one too, but only after the repository's webhook has been set up. A marketplace that still offers "Configure webhook" has no webhook yet. Pushes to other branches start nothing. Whatever the automatic setting, clicking "Re-sync" on the marketplace runs a sync by hand.

Each sync begins with a comparison. Cowork checks the latest commit in the repository against the commit it last synced, and it skips the sync when nothing has changed. When there are changes, Cowork reads the manifest, validates every plugin, and updates the marketplace's plugins to match the repository's current state. The duration depends on the number of plugins and can reach 30 minutes.

A failed sync does not take plugins away from anyone. Members keep the last synced version of each plugin. The remedy is to read the failure message, correct the repository, and re-sync.